Being returned by the Compliance API does not make a signing key trustworthy for the beta Access Transparency log. `GET /v1/compliance/transparency_log/keys` belongs to the serving path, so legitimacy is settled by a list kept outside the API and beyond that path's reach. Keys saved from past responses and keys pinned in tools should be checked against this list, and a key that is not on it is not legitimate. The list is Anthropic's published key fingerprints table.